The practice setting question in the ai-governance-legal cold-start interview is asked once, early in this setup conversation, so later questions about escalation and sign-off branch correctly. The user picks solo or small firm with no hierarchy, midsize or large firm, in-house, government/legal aid/clinic, or none of these. The answer feeds the governance team and escalation matrix, which every skill in the plugin checks before telling the user to loop in someone above them. The plugin is published in Anthropic's claude-for-legal GitHub repository.